**Keeping the shape of a tradeoff in eval results**

An owner of a Claude-powered app may want brief answers yet be unwilling to lose completeness to get them. Grading that preference with a hard cutoff leaves only pass and fail marks, which no longer show how the two goals trade against each other. Recording the underlying value keeps that information and leaves the cutoff as a decision for later. For preferences of this kind, have the eval report a continuous measure rather than a binary grade.